An app that passes images to Claude by URL or by Files API `file_id` has to change its approach on some platforms: each image gets encoded as base64 and placed inside the Messages API request. Amazon Bedrock is one such platform. Model choice is unaffected there, since every Claude model on Bedrock handles image input, but base64 is the sole accepted source.